Thesis-tracker, an equity-research skill in Anthropic's anthropics/financial-services repository, tells Claude to record eight items for a new investment thesis: the company name and ticker; the position, Long or Short; a 1-2 sentence thesis statement; 3-5 key pillars, which are supporting arguments; 3-5 key risks that would invalidate the thesis; catalysts; a target price or valuation, meaning what the stock is worth if the thesis plays out; and a stop-loss trigger, meaning what would prompt an exit. Its sample statement reads "Long ACME — margin expansion from pricing power + operating leverage as mix shifts to software".